Running an agent at 6 AM Los Angeles time every day takes a cron string for the time and an IANA zone name for the place. Claude Managed Agents (beta) resolves such timing to the minute at best, so a cadence measured in seconds can't be expressed. On a scheduled deployment, both values go into `schedule`, an object marked with `"type": "cron"`. As a Python SDK keyword argument it reads:

```python
schedule={
    "type": "cron",
    "expression": "0 6 * * *",
    "timezone": "America/Los_Angeles",
}
```